**Filling in a job spec: a Monday-morning link check**

A documentation team uses a one-page spec for every automated job. Here is the spec for having Claude check the team's public site for dead links each week, with notes on the entries that needed research.

**Product:** Claude Managed Agents, the configurable agent harness that runs on managed infrastructure.

**Trigger:** a scheduled deployment. This is the Managed Agents feature for recurring agent runs on a cron schedule, which is what "every Monday" requires.

**Status and platform:** beta, header value `managed-agents-2026-04-01`, on the Claude API. The product is also in beta on Claude Platform on AWS, Amazon Bedrock and Claude Models on Google Cloud (Anthropic managed). Some features and session behavior differ on those three, so a later move means reviewing the differences first.

**Model:** any supported ID may go in this field.

From the 5.x generation there are thirteen:

```
claude-haiku-5-5
claude-sonnet-5   claude-sonnet-5-5  claude-sonnet-5-6
claude-opus-5     claude-opus-5-5    claude-opus-5-6
claude-mythos-5   claude-mythos-5-1  claude-mythos-5-2
claude-fable-5    claude-fable-5-1   claude-fable-5-2
```

From the 4.x generation there are six:

```
claude-haiku-4-5-20251001
claude-sonnet-4-6
claude-opus-4-5-20251101
claude-opus-4-6   claude-opus-4-7    claude-opus-4-8
```

`claude-mythos-preview` is supported as well.

The team's other tools already use `claude-sonnet-4-6`. It appears on the list, so the team wrote it into the field and recorded `claude-sonnet-5-6` as a supported alternative. The chosen ID goes into the definition of the agent, the object that also holds the system prompt, tools, MCP servers and skills.